**Q: Claude ran some code, then left a spreadsheet and a project document in our project. Our security server saw only the spreadsheet. Bug?**

That matches how file checks work. The feature, in beta for Claude Enterprise, sends covered uploads' details to your AI security server. It covers files, such as a spreadsheet, that Claude saves to a project from the environment where it runs code. It doesn't cover project documents that Claude writes there.

Project documents are covered when a member saves them, or when Claude Code or Cowork on a member's computer writes them while signed in with the member's account. The new version of projects is a separate case: it isn't checked, or isn't always checked.